Finding no match for your observability platform among Anthropic's tracing partners does not mean switching vendors. Claude's OpenTelemetry tracing is meant to show requests in the platform you already have, whether the traces come from the Claude API, the Anthropic SDK or both. One condition applies to a platform outside the partner group: it has to accept OTLP, the OpenTelemetry Protocol. If it does, you can send Claude traces there.